**Why is `stop_reason` null at the start of my Claude stream?**

*I switched my Claude Messages API call to streaming, and I log `stop_reason` from the first event. It's always null. Is this a bug?*

That is expected behavior. The `stop_reason` field tells you why Claude stopped generating, and in a streamed response it is `null` in the initial `message_start` event. The value is provided later, in the `message_delta` event. No other event type provides it, so searching the remaining events won't turn it up. Move your logging so that it runs when a `message_delta` event arrives, and read values such as `end_turn`, `max_tokens` or `tool_use` from there.